Every engineer at a wedding-planning marketplace can open the storage location that holds the Terraform state for its Claude Platform setup, because broad access once made debugging quicker. State is Terraform's record of the resources it manages, and with the Anthropic Terraform provider (`anthropics/anthropic`) it should be readable only by the pipeline that applies the configuration.

The state belongs in a remote backend that offers all of the following:

- encryption
- versioning
- access logging
- access control
- locking

For this team, the main fix is to remove the engineers' read access and leave it to the apply pipeline alone, then confirm that the other properties are in place. Copies need care as well: `.tfstate` files are never committed, and state artifacts in CI are treated as secrets.